An MCP server is how a Claude Managed Agents agent connects to a third-party service such as GitHub, Linear or Slack. Every server declared in the agent config implies a credential; Linear MCP, for instance, needs a Linear API token. The credential is worth noting while the agent is being designed, but it is supplied later, at session setup, where a vault holds one credential per MCP server through `vaults.credentials.create()`.